Deciding which people may use Claude Tag in Slack is one setting, kept on the Claude Tag page (claude.ai's Organization settings › Products › Claude Tag), but an admin can reach it from a second place. On the organization-wide Slack page, the `Advanced` tab shows a `Who can tag Claude` row under `Access`, and its `Edit` leads to that same setting. Organizations that have a parent enterprise organization above them find one more option in this `Access` group, named `Restrict to your verified domains`.